Claude keeps telling a game developer that it can't search his asset scripts, and he wants to file a bug report with more than "search is broken." In Claude Code, repeated failures of the Grep or Glob tools show the message `The search failed, so this is not a "no matches" result`. The useful evidence is the error from ripgrep, the program that runs the search, and a debug log captures it:

1. From the shell, start a session with the same flags as the failing session, plus `--debug-file claude-debug.log`.
2. Send Claude the request that led to the failed search.
3. If the search fails again, find the line containing `rg error (signal=` in the log.
4. Include that line in the report.

```bash
grep -F 'rg error (signal=' claude-debug.log
```

A first occurrence needs none of this, because the message asks Claude to search again.